**Lecture notes: two axes, four cases, one promptable cell**

Before a developer serves its own customers (end customers) with Enterprise Frontier Safeguards (EFS), or with zero data retention (ZDR) on certain models, every offering built on Claude has to be classified as promptable or non-promptable. The classification sets which end customers the offering can serve and how many user profiles the developer needs.

The classification has two axes: the instructions going to Claude and the output coming back.

| Instructions | Output | Example | Class |
|---|---|---|---|
| Open-ended | Open-ended | Coding assistant: ask for anything, get the code Claude writes | Promptable |
| Limited | Not the limited side | Meeting recap: the developer writes the instructions, people get a summary | Non-promptable |
| Open-ended | Limited | Shopping assistant: ask in your own words, get only the developer's listings | Non-promptable |
| Limited | Limited | Fraud check: make a purchase, see "approved" or "declined" | Non-promptable |

Only the first row is promptable, because promptable requires both sides to be open. One reliably limited side is sufficient for non-promptable, provided that the product enforces the limit.

On the output axis, "open-ended" means that end customers can have Claude produce almost anything, such as code, essays, or a video of any scene. "Limited" means that they receive only what the product allows. Catalog listings and answers about a person's own bookings are typical cases.

The top and bottom rows show the consequence. With EFS on Claude Platform, the coding assistant could serve only eligible end customers, whereas the fraud check could serve others as well.